**Getting a git setting to reach Claude Desktop's marketplace clone**

When the clone of a git plugin marketplace depends on a setting like `http.sslBackend`, an administrator of Claude Desktop on 3P has to place it at the system level, and on every device. A value stored with `git config --global` has no effect on the clone. For Windows devices, each key and value is written from a terminal opened as an administrator, using the `--system` option:

```powershell
git config --system <key> <value>
```